Sold listings leave stale Slack channels behind at a commercial real-estate brokerage. An office manager tries to take Claude out of twelve of them by hand. Eleven attempts are refused and one succeeds, so she asks the developer why.

Claude Tag read-only mode is on. In that state, removing a channel from Claude Tag is refused, unless the channel has a setting that stops the API from removing it. A channel with such a setting can be removed manually, which would account for the one success.

The developer should also know a route the mode leaves open. Deleting a channel in Slack is allowed, and doing so removes it from Claude Tag too, so channels can vanish from his inventory while the mode is on. These rules come with the Claude Tag API, a beta for Claude Enterprise organizations only.